**A second attempt gets no relaxed checks**

Being a retry earns a request no special treatment on Claude Platform. Suppose Claude Haiku 5.5 declines a request that forces tool use, and your code resends it to Claude Sonnet 5.5 with only the model changed. Claude Sonnet 5.5 rejects forced tool use, even though Claude Haiku 5.5 allowed it. The cause is fallback model validation: the model that takes over checks the retry as it would any request, so every setting that varies by model has to suit it.